# Decision guide: missing buttons and failed starts in Zoom Video SDK recording

This guide covers `RecordingControls`, the example React component in the Zoom plugin's cloud recording guide for the Zoom Video SDK for Web (anthropics/knowledge-work-plugins repository).

**No recording buttons appear.** The component renders them only if `isHost && canRecord` holds, so one of the two values is false. `isHost` is a prop. `canRecord` is state that begins as `false`, as `showConsent` does, while `status` begins as `RecordingStatus.Stopped`. Inside `useEffect`, the component fills in real values from the recording client:

```typescript
const recordingClient = client.getRecordingClient();

// inside useEffect
setStatus(recordingClient.getCloudRecordingStatus());
setCanRecord(recordingClient.canStartRecording());
```

If `canRecord` stays false, look at the account. The recording guide advises checking `canStartRecording()` first because recording must be enabled on the Zoom account.

**An expected button is absent.** The set depends on `status`:

- Neither recording nor paused: "Start Recording", which calls `startCloudRecording()`.
- Recording: "Pause" (`pauseCloudRecording()`) and "Stop" (`stopCloudRecording()`).
- Paused: "Resume" (`resumeCloudRecording()`) and "Stop".

Every one of these calls is awaited within try/catch, and the component logs any failure with `console.error`.

**"Start Recording" is pressed and the call fails.** The recording guide's separate error-handling example reads `error.type` on the error caught from `recordingClient.startCloudRecording()`. A type of `'INVALID_OPERATION'` points to recording being unavailable or already in progress. A type of `'INSUFFICIENT_PRIVILEGES'` indicates that this user has no permission to record.